**Should our CI auto-merge minor bumps of the `Anthropic` NuGet package?**

*Our dependency bot merges minor updates without review, since SemVer says only majors break things. Is that safe for Anthropic's C# SDK?*

Not unconditionally. The Anthropic C# SDK generally follows Semantic Versioning (SemVer 2.0.0), the convention under which breaking changes wait for a new major number. The important word is "generally": certain backward-incompatible changes may be released as minor versions. Two kinds qualify. One is a change to library internals that are technically public but neither intended nor documented for external use. The other is a change that isn't expected to affect the vast majority of users in practice. Your bot's rule assumes a strict guarantee that this package doesn't give, so let your build and tests pass before a minor bump merges.